**Q: Am I right that a fold in the single-agent-loop-kit should shrink the system prompt, and that I shouldn't delete the old subagent's files yet?**

A: Right on both counts. When Anthropic's single-agent-loop-kit wires a folded subagent into the main agent, it removes that subagent's route from the router and deletes the router rules about it, so the system prompt should get shorter. If you catch yourself adding to the prompt instead, the kit says that content probably belongs in the skill. The subagent's code and prompt stay in the repo, unused, until the person says keep. Because the route is already gone, the variant scored on the eval is the system you would keep.